**Can admins set a default effort level in Claude Desktop and make it always start on the default model?**

Claude Desktop v2.110.0 (2026-09-15) added managed keys for both, plus two for the model catalog. `defaultModelEffort` sets the default model effort to `low`, `medium`, `high`, `xhigh` or `max`. `alwaysStartWithDefaultModel` is a boolean for always starting with the default model. `modelCatalogEnabled` is a boolean for model catalog metadata, and `modelCatalogUrl` is a string holding the model catalog URL. Those are the MDM names. The JSON names under `models` are shorter:

```json
{
  "models": {
    "defaultEffort": "<low|medium|high|xhigh|max>",
    "alwaysStartWithDefault": "<boolean>",
    "catalogEnabled": "<boolean>",
    "catalogUrl": "<string>"
  }
}
```